An anatomy explorer built by Claude from the `@ebi-gene-expression-group/anatomogram` SVGs targets its elements through the UBERON ontology IDs embedded in those files. Optimizing the SVGs strips the IDs out unless the build is told to keep them. To preserve the identifiers, state in the prompt to Claude that optimization must run with this option:

```
cleanupIds: false
```